Unit tests pass for a courier company's Python service that vets employee prompts to Claude, yet almost every real call from Anthropic fails authentication. The tests used a made-up secret of letters and digits and a body built by the same JSON library.

Those tests hid the two mistakes behind most signature bugs in Inference hooks, the Claude Enterprise-only feature that sends prompts to such an AI security server. First, the HMAC must cover the body exactly as it arrived, before any JSON parsing or re-encoding. Second, the secret is the text after `whsec_`, and it uses the standard base64 alphabet, as does the signature in the header. A URL-safe decoder produces the wrong key bytes whenever the secret includes `+` or `/`, and most secrets do.

```python
key = base64.b64decode(secret.removeprefix("whsec_"), validate=True)
payload = f"{message_id}.{timestamp}.".encode() + body  # body as received
```